`reply` is the tool in the Claude Code Discord plugin that sends to a channel. It takes `chat_id` and `text`. Two parameters are optional: `reply_to`, a message ID used for native threading, and `files`, absolute paths of attachments, with a maximum of 10 files at 25MB each. The tool auto-chunks its text, attaches any files to the first chunk, and returns the ID or IDs of the sent messages.